The `incident-triage-runbook` skill from Anthropic's "Ship Your First Managed Agent" workshop (anthropics/cwc-workshops) has the agent close its incident reply with a single line at the bottom, in this form:

> **Root cause:** `<sha>` — one sentence on the mechanism.

Here `<sha>` is the commit SHA of the deploy that caused the incident. If the cause wasn't a deploy, the component or upstream dependency takes the SHA's place, for example `db-primary` or `stripe-api`. The explanation remains one sentence in either case.